**Q: Which Claude SDKs keep going down the fallback list after a retry fails, and which give up? Non-streaming.**

A: With the client-side refusal fallback middleware (beta), only C# and Ruby continue. When a non-streaming retry returns an error, those two run the next entry, whereas Python, TypeScript, Java, Go and PHP raise the error. C# and Ruby part ways at the end of the list: if the last entry fails, C# raises that entry's error and Ruby hands you the refusal. A 400 error has one extra step. Go and PHP first resend a retry that had a credit token once without it, and C# does so when the entry also sets fields other than `model`.